**I'd love a podcast look in Zoom, with two people side by side over my own background and their rooms removed. What's the basic recipe?**

The two-person podcast example in the Zoom plugin's Layers API reference (anthropics/knowledge-work-plugins) uses two layers. First, paint a background on a canvas and pass its `getImageData()` result to `zoomSdk.drawImage` at zIndex 0. Then draw host and guest with `zoomSdk.drawParticipant` at `zIndex: 1`, where `cutout: 'person'` removes their backgrounds.

```javascript
const canvas = document.createElement('canvas');
canvas.width = 1280;
canvas.height = 720;
const ctx = canvas.getContext('2d');
// ... draw on canvas ...
const imageData = ctx.getImageData(0, 0, 1280, 720);
await zoomSdk.drawImage({ imageData, x: 0, y: 0, zIndex: 0 });

await zoomSdk.drawParticipant({
  participantUUID: hostUUID,
  x: 40, y: 100, width: 580, height: 500,
  zIndex: 1, cutout: 'person'
});
await zoomSdk.drawParticipant({
  participantUUID: guestUUID,
  x: 660, y: 100, width: 580, height: 500,
  zIndex: 1, cutout: 'person'
});
```

The host sits on the left and the guest on the right.